**Case study: copying one part number from a long catalog page**

Consider a parts catalog with hundreds of rows and very small print, and an application that gives `claude-opus-5-5` the browser use tool (`browser_toolset_20260801`) through the Claude API. The sequence below is one way the member tools cover the task; the application's own browser automation performs every call.

The first call is `read_page` with no `filter`, which returns the accessibility tree for all visible elements, each tagged with a reference like `[ref_2]`. The wanted row is off screen, so the next read includes elements outside the viewport:

```json
{ "filter": "all" }
```

That tree is too big. The application cuts it at 50,000 characters and says so in the returned text. Two inputs shrink the next attempt: `depth`, which caps how deep the tree goes (default 15, minimum 1), and `ref`, which restricts the read to one element's subtree, here the table.

With the row's reference known, `scroll_to` brings that element into view. The alternative, `scroll`, needs a viewport coordinate and a `scroll_direction`, and moves 1 to 10 wheel notches per call (3 by default).

A `screenshot` then captures the viewport as an `image` block. The digits are hard to read, so `zoom` returns a cropped, upscaled image of a rectangle given as `[x0, y0, x1, y1]` in viewport pixels:

```json
{ "region": [40, 310, 520, 360] }
```

To select the text, `triple_click` on the cell's reference or coordinate typically picks a whole line or paragraph. Like the other click members, it accepts optional `modifiers`, a chord such as `"shift"` held during the click, and an optional `tab_id` that defaults to the active tab.